Export-and-archive and on-demand retrieval are the two retention designs for a Compliance API integration. On-demand retrieval, with no parallel copy, is the rule. Export-and-archive applies in six cases:

- A legal-hold or audit horizon exceeds 6 years for activity metadata or local session transcripts.
- The content-retention policy is shorter than the eDiscovery horizon.
- Local session transcripts must outlast a finite custom conversation retention period.
- Chat content or remote session transcripts must be retained after deletion.
- Claude Tag session transcripts must be retained.
- A workflow might issue a hard-delete.